**Retrying a background session after freeing memory**

Once you have freed memory on the machine, a Claude Code background session that failed before it finished starting can be retried from its row in agent view, the research-preview screen opened with `claude agents`. Hit `Enter` on the row, repeat if the footer prompts for it, and the supervisor that manages background sessions launches a fresh process. These steps apply to a row whose status carries `possibly low memory — free some up and retry`, a note that names a suspected cause and not a confirmed one.